Nine signing algorithms are acceptable for a JWT traded for an Anthropic access token under Claude Platform's Workload Identity Federation. Three are ES variants (ES256, ES384, ES512), three are RS variants (RS256, RS384, RS512) and three are PS variants (PS256, PS384, PS512), all asymmetric. HMAC signatures (`HS256`, `HS384`, `HS512`) and `none` are turned away. A 20 KiB token is also over the limit, whatever its signature, because the maximum is 16 KiB. These constraints apply to the exchange request's `assertion` field.